Choosing among a percentage coupon, a free shipping threshold, a bundle or no offer is a profit question for a Wix Stores merchant. A skill in the Claude plugin WiX Stores Sales & CRO - Automations.app addresses it by working out contribution profit and break-even conversion, comparing the orders to be expected, and running a check on discount stacking. That skill is `wix-stores-discount-profit-calculator`.